**Q: My MCP server has to ask the user for something midway through a task. Is there just one way to do that?**

There are two, both sent as an `elicitation/create` request, which is how a server asks the user for more information through the client. In the Model Context Protocol specification (2026-07-28), the request's parameters are either `ElicitRequestFormParams` or `ElicitRequestURLParams`.

Form mode (`"form"`) has the client present a form, and it is for non-sensitive information such as a GitHub username. URL mode (`"url"`) gives the user a URL to visit, and the specification's example for it collects sensitive data, namely an API key. So a username or contact details fit a form, while a secret like an API key follows the URL pattern.